**My federation rule ID and org ID ended up in Helm's release Secrets after installing the MCP tunnel chart. Is that a leak?**

It isn't. Values under `api.wif.*`, such as `federationRuleId` and `organizationId`, are identifiers and not secrets, so their presence in Helm release-history Secrets poses no risk. The object to guard is a different one: the `mcp-tunnel` Secret that the chart's setup component creates during a programmatic-access install. It contains the tunnel token and the TLS private keys, which makes it the sensitive data at rest in this deployment. Apply whatever practices your organization normally uses to protect Kubernetes Secrets to the namespace that holds it. This is for the Anthropic Helm chart for MCP tunnels on Claude Platform, currently in research preview.